A transcription service has one background worker that calls Claude for all of its business customers. The company now has a workspace with zero data retention (ZDR) for eligible customers and another with 30-day retention for everyone else. The worker holds a single credential, and the developer wonders how a request ends up in the right place.

The mechanism differs by platform. On the Claude API, a workload needs a credential for every workspace it uses. A service account's federated token is one such credential. This worker touches two workspaces, so it needs one credential for each and picks between them per customer.

On Claude Platform on AWS and on Claude Models on Google Cloud (Anthropic managed), the workspace is instead named in each request. If the transcription worker ran on one of those platforms, the developer would set the workspace on every call.